`Raw()` and `RawJSON()` are the Anthropic Go SDK's accessors for undocumented properties in a Claude API response. Each one hands back raw JSON as a string, read from a response struct. In the lines below, `message` is such a struct, for example the result of `client.Messages.New()`, and `my_field` is a placeholder name.

```go
extra := message.JSON.ExtraFields["my_field"].Raw() // property the struct doesn't define
id := message.JSON.ID.Raw()                         // property the struct defines
whole := message.RawJSON()                          // the entire response
```